The data team behind a Claude-powered SQL query assistant has committed its eval: sample questions, a runner script and a grader, built with `/claude-api build-eval`. One analyst pasted her own HTML-generating script next to it, because the repo held nothing that turned results into a readable page.

Her script is unnecessary. The claude-api skill includes a lite report builder, `shared/evals/report/build-report-lite.mjs`, which produces `report.html`. It ships with the skill, so by default it is missing from the team's repository. The file is 15 KB and has no dependencies, and copying it into the committed eval directory makes the eval fully self-contained:

```bash
cp "<base directory>/shared/evals/report/build-report-lite.mjs" <eval directory>/
```

Here `<base directory>` is the "Base directory for this skill" shown when the skill loads. After the copy is committed, anyone with the repo can run the builder with `node` against `.claude/hillclimb/<flow>/`.